**Q: Writing a Deny for long-term Amazon Bedrock bearer tokens. What goes in Resource, and what's the condition?**

Use `*` as the `Resource`. For the condition, use the `StringEquals` operator and require the endpoint's token-type key to equal `LONG_TERM`.

Bearer tokens, which AWS names Amazon Bedrock API keys, work on two endpoints, so the policy has two Deny statements built the same way. In the statement that denies `bedrock-mantle:CallWithBearerToken`, the key you compare is `bedrock-mantle:bearerTokenType`. In the one that denies `bedrock:CallWithBearerToken`, which covers the `bedrock-runtime` endpoint, the key is `bedrock:bearerTokenType`. Both statements have `Resource` as `*`, and both test for the exact value `LONG_TERM`.